A strict parser that fails on any unlisted value is a poor fit for Plugins API errors in Claude Enterprise. Known cases such as `scan_pending` or `plugin_name_taken` can have dedicated branches, but the default branch should follow the HTTP status: an unknown code on a 409 gets the client's ordinary 409 handling. This matters because further values may appear over time in `error.details.error_code`.